**Claude privacy settings page**

The privacy settings at claude.ai/settings/data-privacy-controls are where Claude Free, Pro and Max users adjust their privacy and model improvement choices. Model improvement refers to allowing Anthropic to use chats or coding sessions to help improve Claude. Users keep full control over these settings and can change them at any time. The same control applies to people who use Claude Code with one of these consumer accounts.